**Q: A coworker pointed me to Anthropic's interactive prompting tutorial on GitHub and said it's the definitive guide for Claude. Can I follow it to the letter?**

Use it for fundamentals, with one caution. The GitHub prompting tutorial, in the repository `anthropics/prompt-eng-interactive-tutorial`, is an example-filled interactive tutorial on prompt engineering fundamentals, and it suits people who learn by doing. It was written for Claude 3 models, though, so it isn't the final word. Where its advice differs from the Claude docs page "Prompting best practices", follow that page, which is the living reference and has model-specific tuning guidance for Claude's latest models.

The tutorial is at https://github.com/anthropics/prompt-eng-interactive-tutorial.